**Testing a Claude prompt change in about a minute**

An engineer waiting on a pull request needs a verdict quickly, so the continuous integration (CI) workflow runs only a few of the eval suite's cases and turns their score into a pass or fail. Meridian, the fictional consultancy in a Claude Academy demo from August 2026, used 10 cases out of 50, chosen to span all report types. Claude Haiku 4.5 got through them in roughly a minute, and with 88% set as the lowest passing score, at most one case could fail. This quick per-pull-request subset is called a smoke eval.